**An unexpected question in a freshly cloned folder**

Lucía, a freelance web developer, clones a new client's repository and wants several Claude Code tasks running in it at once. She types:

```bash
claude agents
```

A dialog about trusting the folder appears where she expected the session list.

The command opens agent view, the research-preview screen for dispatching and watching background sessions. Claude Code v2.1.225 made it show the workspace trust dialog first in any directory not yet trusted, the same dialog that `claude` shows on startup. Accepting saved trust for that workspace and continued into agent view. Declining exited without opening it. Before v2.1.225, `claude agents` opened with no question, which meant dispatched sessions ran in a directory the user had never been asked to trust. If Lucía is comfortable with the repository, she accepts and starts dispatching; if she declines, she is back at her shell.